**Code execution: the caching consideration in brief**

Code execution, one of the Claude API's server tools, has a container whose state is independent of the prompt cache. The prompt cache holds a request prefix ordered `tools` → `system` → `messages`, and container state is not tied to it. One related behavior applies to server tools generally: when a request already has at least one `cache_control` marker, the API automatically places a breakpoint with the default 5-minute TTL on the server tool result before the next iteration of the agentic loop.